Grades on a custom hillclimb results page come with context beside them: what the eval case expects and the grader's reasoning. A hillclimb is the round-by-round improvement of a Claude app against an eval, and the page is written into the flow directory. One condition changes what is shown. If the app under test can read the flow directory, the expected answers are left off the page.